**First time writing up performance work. My draft on speeding up our Claude API service has grown to about twenty bullet points, some pretty marginal. Does the length help my case?**

It works against you. Padding a list of Claude API latency options with items that don't matter is a failure mode, and the report should hold only the handful of things that bear on the decision. For each bullet, ask whether it could affect what your reader chooses, and cut it if it couldn't.

Be careful not to trim into the opposite mistake, which is hiding what wasn't tried. An option that matters to the decision but was never tested stays in the write-up, marked as untested.